**Q: I'm writing a pre-flight checklist for restoring a self-hosted Claude Managed Agents backup. What has to be in place before I start?**

Have these ready:

1. **The backup file and its backup key**, both produced when you backed up the database. Restore commands call them `cma_server-<old-version>.dump.age` and `cma-backup.agekey`; substitute your real paths.
2. **The `age` encryption tool**, version 1.4.0 or later, which decrypts the backup during loading.
3. **The old release's archive and settings**, with its files prepared and idle cleanup switched off.
4. **Enough disk for two databases**, since the current database remains until you delete it.
5. **A database administrator login**, on Kubernetes deployments only. You need it for creating, renaming and deleting databases.